**Read-only display widgets in build-mcp-app**

The build-mcp-app skill, one of three skills in Anthropic's mcp-server-dev plugin, tells developers not to block on widget results for read-only tools. A widget, meaning a UI component an MCP app renders in chat, that only displays data, such as a chart or a preview, shouldn't need a user action to complete. The tool should put two things in the same result: the display widget and a text summary. With the summary available, Claude can continue reasoning without waiting.